**Text entry in a TS desktop driver for Claude: method signature, plus anything I need at construction?**

The computer use tool called `type` is implemented as `type_`, with a trailing underscore, in the Anthropic TypeScript SDK's beta computer toolset. The characters to enter arrive in `input.text`:

```typescript
protected override async type_(
  ctx: BetaToolsetCallContext,
  input: BetaComputerTypeInput
): Promise<void> {
  await this.display.type(input.text);
}
```

`this.display` stands for your own desktop wrapper. At construction, a `BetaAbstractComputerToolset20260801` subclass that implements `type` or `key` (and likewise `hold_key`) has to receive `confirm`, the callback that approves or declines calls. Leave it out and the constructor raises a configuration error. The exception is when `configs` turns those tools off.